**I replied "approve it" from chat, and then tried just "yes", but Claude Code is still waiting in the terminal. Shouldn't either of those work?**

Neither one counts as a verdict. A channel with permission relay recognizes approvals with a regex that expects a verdict word plus the five-letter request ID:

```ts
/^\s*(y|yes|n|no)\s+([a-km-z]{5})\s*$/i
```

`approve it` and a bare `yes` both fail that pattern, so the inbound handler passes them to Claude as normal chat messages, and the local terminal dialog stays open. Reply with the ID shown in the relayed prompt, for example `yes abcde` or `no abcde`. You can also answer at the terminal, which stays live during relay. Claude Code channels are in research preview.